A person who wants to reach AirOps workspaces, Brand Kits and AEO analytics from Claude can find a plugin for that purpose in the Claude marketplace on claude.com. The entry sums up its function in one line, "Access your workspaces, Brand Kits, and AEO analytics", and it carries the tagline "Craft content that wins AI search". The plugin is named AirOps.